**Test plan: negative cases after a migration to Claude Platform on AWS**

A Python team has replaced `AnthropicBedrock` with `AnthropicAWS`, the client for the Anthropic-operated Claude Platform on AWS. Before release, it breaks the setup on purpose and checks that each fault surfaces where expected.

**Cases 1 and 2: a required value is absent.** With no constructor arguments and either `AWS_REGION` or `ANTHROPIC_AWS_WORKSPACE_ID` unset, building the client must throw. No network access is needed, because no request is sent.

```python
import pytest
from anthropic import AnthropicAWS

@pytest.mark.parametrize("name", ["AWS_REGION", "ANTHROPIC_AWS_WORKSPACE_ID"])
def test_missing_value_throws(monkeypatch, name):
    monkeypatch.delenv(name, raising=False)
    with pytest.raises(Exception):
        AnthropicAWS()
```

The test environment sets both variables, so each run removes only one. The region case guards against a leftover habit: `AnthropicBedrock` falls back to `us-east-1`, while this platform has no fallback and needs the region as a constructor argument or in `AWS_REGION`.

**Cases 3 and 4: a value is present but access is wrong.** One run uses a wrong `workspace_id`, and another uses a principal that lacks a needed IAM action. These are the two causes to check when a call returns 403, a status which shows that the request reached the server. The team's alert text for a 403 names both.

**Case 5: a memory store on the wrong environment.** The team's Managed Agents code creates a session on a self-hosted environment and attaches a memory store. Expect rejection at session create, since this platform disallows that combination. As a control, the same request against a cloud environment should attach the store as usual.